A paralegal at a retail chain is finally recording the end of a lease dispute. The settlement was signed weeks ago, and he is unsure whether to enter that day or today.

In the matter-close skill of the litigation-legal plugin in Anthropic's claude-for-legal repository, the resolution date is the date the matter actually ended. The skill gives three examples of that moment: the settlement was executed, the order was issued, or the dismissal was filed.

For his lease dispute, the resolution date is the day the settlement was executed, not the day he runs `/matter-close`. Today's date has its own place: the skill writes it to `last_updated` in `_log.yaml`, the matter log, since the close is the last touch on the matter.